An agent that converts old recipe-site templates to a new framework may ask a stronger model for direction several times in one request. Its developer wants a firm size limit on each answer and fears that the first consult would use up a shared allowance.

The advisor tool (beta, header `advisor-tool-2026-03-01`) lets an executor model consult an advisor model, and in the Messages API its definition accepts `max_tokens`. In Python:

```python
tools = [
    {
        "type": "advisor_20260301",
        "name": "advisor",
        "model": "claude-opus-5-6",
        "max_tokens": 2048,
    }
]
```

This caps the total output of the advisor, here Claude Opus 5.6, counting thinking plus text. Every advisor call gets the cap independently; calls in the same request do not share it. Three consults can each produce up to 2048 tokens. The top-level `max_tokens` does not bound advisor output, and Managed Agents has no such option for its advisor.